"Let's move to another model so we stop paying for old reasoning," suggests the product manager of a used-car valuation service. The service's agent runs on `claude-fable-5-1` through the Claude API, thinking between calls to auction-price and mileage-history tools.

The switch wouldn't remove that charge. A tool loop counts as one assistant turn until Claude gives its full response, and within it every model keeps the thinking from earlier requests in the context, where it is billed as input. `claude-opus-5-5`, `claude-sonnet-5` and `claude-haiku-4-5-20251001` behave the same way on this point as `claude-fable-5-1`.

Other features are relevant to the goal. A task budget gives Claude a target for the whole turn. Prompt caching stores thinking blocks with the tool results after them, provided the `thinking` setting doesn't change mid-turn, because such a change makes cached messages miss.